An intern building a screen-control agent thought he had found an easy saving: keep only the few most recent screenshots and swap older ones for a short text stand-in. After the change, his cache hit rate collapsed once the run grew long.

The README of Anthropic's computer-use-best-practices quickstart, part of the claude-quickstarts repository, explains the cause. Prompt caching helps only when the prefix of a request, its opening portion, is byte-identical from one call to the next. The naive rule, "keep the last N images, replace older ones with a placeholder", breaks that condition. As soon as the history holds more than N images, each new turn pushes out a different screenshot. The prefix therefore changes on every turn, and the cache misses on every turn.

The quickstart's default `"interval"` pruning strategy exists to avoid this by keeping the same images replaced for many turns in a row.